**Giving a Claude Agent SDK agent access to GitHub through Docker**

To let a Python agent built on the Claude Agent SDK work with issues, pull requests and CI/CD workflows, you can run GitHub's official Model Context Protocol (MCP) server in a container. This needs a running Docker installation and a GitHub Personal Access Token. The Claude Cookbook's observability agent notebook of September 12, 2025 describes the container launch with three keys, `command`, `args` and `env`, nested under `github` in a dict named `github_mcp`:

```python
import os

github_mcp = {
    "github": {
        "command": "docker",
        "args": ["run", "-i", "--rm", "-e", "GITHUB_PERSONAL_ACCESS_TOKEN",
                 "ghcr.io/github/github-mcp-server"],
        "env": {"GITHUB_PERSONAL_ACCESS_TOKEN": os.environ.get("GITHUB_TOKEN")},
    }
}
```